**Q: One of our eval cases has both `prompt.md` and `case.yaml`, and they disagree on a couple of settings. Which file wins?**

For `claude plugin eval` in Claude Code (v2.1.269 or later), the frontmatter in `prompt.md` takes precedence over the matching field in `case.yaml`. If `case.yaml` gives `max_turns` one value and `prompt.md` gives it another, the `prompt.md` value applies.

`disallowed_tools`, the list of built-in tools removed from the case, is the one exception, because the lists from the two files combine. With `[Agent]` in one file and `[TaskStop]` in the other, both tools are removed.

The body of `prompt.md` serves as the prompt. Graders accumulate too: the ones listed in `case.yaml` come first, and the files in `graders/*.md` are added after them.